**Does Anthropic run any hands-on training for Claude Code, and what does it cost?**

Yes. Anthropic offers a workshop called "Claude Code, Level 1: From Ticket to Pull Request", and it is free. The session is virtual, lasts 90 minutes, and is offered on multiple dates. Its goal is in the title: attendees start from a ticket and use Claude Code to take it all the way to a reviewed pull request within the 90 minutes. The work moves through setting context, planning, building and checking the change, one topic at a time.